Marcus hosts Claude Managed Agents (CMA) sandboxes on GKE with its add-on. The add-on serves SandboxClaims, so he assumes the pooled setup will work, yet its admission policy bans every kubelet-issued credential in a sandbox pod, including the projected token that setup relies on.

He needs the direct path of `cma-dispatcher`, the program that gives each CMA session a sandbox pod:

```sh
cma-dispatcher -claim-mode direct
```

On this path the dispatcher creates the Sandbox itself, with no claim. It puts a fresh per-sandbox nonce in a Secret that only the pod's fetch container reads, through an env valueFrom. The pod presents that nonce as proof of identity, and the dispatcher accepts it only from the address of the sandbox's own Running pod. The same mode fits any cluster that bans projected tokens in a sandbox.